Links inside a billing workflow keep breaking in Mateo's MCP client. The file `skill://acme/billing/refunds/SKILL.md` mentions `references/GUIDE.md`, and his code attaches that path directly after `skill://`, which produces an address that misses the guide.

The MCP Skills Extension (SEP-2640, created 2026-04-23) defines the right base. Internal references within an Agent Skill served over MCP are relative paths, as in the filesystem form of the Agent Skills specification. A client resolves them against the skill's root, which is the directory containing `SKILL.md` and not the scheme root:

```text
SKILL.md:   skill://acme/billing/refunds/SKILL.md
reference:  references/GUIDE.md
resolved:   skill://acme/billing/refunds/references/GUIDE.md
```

Mateo's fix is to take the directory that holds the `SKILL.md` and resolve the reference from there, exactly as a filesystem path would resolve. The client then reads the resulting URI with the standard `resources/read` method.